**Claude account sign-in in Claude Code 2.1.273**

Sign-in with a Claude account asked for more in Claude Code 2.1.273, released on September 15, 2026. Alongside the access it already requested, the sign-in began to request access to the user's claude.ai plugins as well. The change was stated specifically for signing in to Claude Code with a Claude account.